**Questions about what to verify in the Claude Security plugin**

*Does anything check a patch before I see it?*
Yes. In the Claude Security plugin for Claude Code, a patch is reviewed before delivery by an agent that is independent of the agent that wrote it. The reviewer runs your project's tests when it can, so a test run isn't assured in every project. It also reads the diff on its own terms for anything new the patch might introduce.

*Can I ignore findings that a triage rejected?*
No. Vulnerability Triage, which tests an existing list of findings against your code, places its rejections under **Not validated** in `FINDINGS-TRIAGE.md`. A real finding stands a higher chance of landing there when your list gives it only a few words of description, so go through those entries yourself.

*What happens if I let the threat model command read my connectors?*
While `/claude-security:threat-model` drafts a threat model, Claude asks what else it may read. If you allow connectors, the terms it searches with leave your machine, and they can include words from your scan report. Content in a connector can mislead Claude, and so can text that you paste.

*Why review the threat model draft before saving?*
The file is meant to be given to later scans, and an incorrect statement in it can hide a vulnerability from them. Read the draft first, and choose **Yes** only when it is right. It is then saved as `.claude-security/threat-model.md`.

*Will the next scan use that file?*
To be sure that it does, name `.claude-security/threat-model.md` in your scan request.